**A checklist for a code review**

Hiro leads a small team at a travel agency. A junior developer has submitted a change that converts their Python script, which sends brochure pictures to Claude through the Claude API, so that it handles PDF itineraries. Hiro wants to know what a complete conversion should touch.

Adapting image code to PDFs involves four edits:

- The file extension changes from `.png` to `.pdf`.
- The content block's `"type"` changes from `"image"` to `"document"`.
- The `"media_type"` changes from `"image/png"` to `"application/pdf"`.
- The variable `image_bytes` is renamed `file_bytes`. This edit is for clarity only.

After those edits the code reads:

```python
import base64

with open("itinerary.pdf", "rb") as f:
    file_bytes = base64.standard_b64encode(f.read()).decode("utf-8")

block = {
    "type": "document",
    "source": {
        "type": "base64",
        "media_type": "application/pdf",
        "data": file_bytes,
    },
}
```